After a Claude model tier clears the eval's quality floor at some effort level, a cost-reduction search stops testing that tier's other effort levels and moves to the next tier down. It also gains a price ceiling: no cell (a pairing of tier and effort) is entered afterward unless its projected cost falls below the cost of the passing cell. That ceiling is called c*, the passing cell is the incumbent, and the move is the pass step of the model × effort walk.